**Q: I've run plenty of backtests that looked great until trading costs ate everything. If I describe a strategy to Claude with the Keel plugin, am I right that costs are part of the test?**

Yes. According to Keel's listing in the Claude marketplace, backtests run on real Hyperliquid history with fees and slippage included. Slippage is the gap between the price a trade expects and the price it gets. The workflow has three steps once Keel is connected: you describe a strategy for Hyperliquid perpetual futures (perps), Claude builds it from Keel's strategy components, and Claude backtests it and explains the results. Keel also states that backtest results do not predict future returns, so even a test that counts costs describes only the past.